**Checking results before the whole channel sees them**

At a consulting firm, account leads ask Claude in Slack channels to draw on tools linked to their own accounts. One lead has taken to watching each thread and deleting posts that show more than she meant to share. The firm's admin wants the check to happen before anything appears.

Claude Tag offers that control on the Enterprise plan. For work done with a user's personal connectors in a channel, an admin can require the user's review of every result before it posts. Personal connectors are tool connections that belong to one user, and Claude uses them in a channel only for that user's own tasks, after the user allows it.

With the requirement on, the reviewer is the user whose connectors did the work, so the account lead sees each result before her colleagues do.